A Zoom Windows Meeting SDK program does not have to hand controller pointers from function to function, because any part of the code can ask `meetingService` for the controller again. Repeated requests yield an identical pointer, as this audio example from the Zoom plugin in anthropics/knowledge-work-plugins shows:

```cpp
IMeetingAudioController* ctrl1 = meetingService->GetMeetingAudioController();
IMeetingAudioController* ctrl2 = meetingService->GetMeetingAudioController();
// ctrl1 == ctrl2 (same pointer)
```

The plugin's guide explains the behaviour by the design of the SDK: each feature controller is a singleton, a single shared instance.